**I copied the trace link pattern with `/workspaces/default/` in it, but our API key belongs to a different workspace. Is `default` a fixed part of the URL?**

It isn't fixed. The trace URL for a Claude Managed Agents session (beta `managed-agents-2026-04-01`) has two variable parts, the workspace and the session ID:

```
https://platform.claude.com/workspaces/default/agents/sessions/sesn_abc123
```

The segment `default` applies when the API key is in the Default workspace. Since yours is in another one, put your workspace ID in that position. The final segment, `sesn_abc123` here, is the `id` that `POST /v1/sessions` returned when you started the session, so swap in your own. The link lives on `platform.claude.com`, whereas the API requests go to `api.anthropic.com`.